Files API is the name of the Claude Platform feature for uploading and downloading files. On the upload side, you send a file once and point to it in later requests by its `file_id`. On the download side, you can retrieve files that were created by skills or by the code execution tool.